**Subject pattern** decides which tokens count as your app's when it uses signed-JWT authentication for signing in with Claude (beta). Your back end's tokens have to match the pattern in their `sub` claim. As an alternative, set claim conditions under **Advanced match options**. Since `auth.claude.com` accepts every matching token from your identity provider, write the pattern or conditions as narrowly as your back end allows.